**Q: I'm new to the Zoom Video SDK on Windows and hit three things in one afternoon: build errors, a complaint about an abstract class, and "DLL not found". My guess is that the last one just means I didn't copy some files. Right?**

Yes. The quick checklist in the "Common Issues" guide of the Zoom plugin for Claude attributes "DLL not found" to DLLs that weren't copied, and the fix is to copy the SDK's `bin\` folder to your output directory. Your other two problems have separate causes. The checklist traces build errors to include order or missing headers. It traces the abstract class error to missing delegate methods, meaning callback methods that your delegate class hasn't implemented.